Artifacts became available to Claude Enterprise organizations that have Zero Data Retention (ZDR) for Claude Code, according to an entry in Anthropic's Claude changelog. These organizations had no access to artifacts before the change. They can now use artifacts in two places, in chat and in Claude Cowork on desktop, once an Owner of the organization has turned the feature on.